**The `BetaSpendLimitIncreaseRequest` object**

In the Claude API's beta organization API, a request to raise a spending limit is represented by a `BetaSpendLimitIncreaseRequest`. The Deny Spend Limit Increase Request endpoint returns this object. Its ten fields fall into three groups.

The first group describes the request itself. The `type` field always holds `"spend_limit_increase_request"`, and `id` is a string. The submitter appears in `actor`, and `created_at` is a date-time. The `period` field takes one of three values: `"daily"`, `"monthly"` or `"weekly"`.

The second group records the outcome. A request's `status` is `"pending"`, `"approved"` or `"denied"`. How it was resolved is given in `resolution`, which is `null` while the request is pending. Whoever approved or denied it is named in `resolved_by`, and `resolved_at` carries a date-time string. Either of those two can be null. The distinction between `actor` and `resolved_by` matters: the first asked, and the second decided.

The third group is a single field, `spend_summary`, which gives spending context. It is null or a `BetaSpendSummary`, the same per-member row that the effective-limit report at `GET /spend_limits/effective` provides. The row contains `actor`, `amount`, `auto_raise`, `currency`, `period`, `period_to_date_spend`, `scope`, `source` and `spend_limit_id`.

Within that row, `auto_raise` depends on two of its neighbours. It is the automatic raise belonging to the limit that `spend_limit_id` identifies. A value appears only when two conditions hold together: `source` is the member's own per-user limit, which has type `user`, and that limit has an automatic raise. In every other case `auto_raise` is `null`.